**How to set up the Claude Cookbook orchestrator-workers recipe in Python**

These steps prepare the orchestrator-workers example from the Claude Cookbook (published December 19, 2024), in which an orchestrator LLM plans subtasks and worker LLMs perform them.

**1. Check the interpreter.** Python 3.9 or higher is required.

**2. Install the SDK and export an Anthropic API key.**

```bash
pip install anthropic
export ANTHROPIC_API_KEY='your-key'
```

**3. Import the helpers and pick the model.**

```python
from util import extract_xml, llm_call

MODEL = "claude-sonnet-5-5"
```

Both helpers live in the recipe's `util.py` module. `llm_call(prompt, system_prompt="", model="claude-sonnet-5-5")` sends a prompt to Claude and gives back the text of the response. `extract_xml(text, tag)` uses a regex to pull out whatever sits inside the named XML tag. No key appears in the code, because the utilities authenticate by reading `ANTHROPIC_API_KEY` from the environment.

The recipe assigns `claude-sonnet-5-5` to both roles, describing it as a fast, capable model for the orchestrator and the workers alike.

**4. Construct the coordinator and run a task.** The recipe's `FlexibleOrchestrator` class takes `orchestrator_prompt`, `worker_prompt` and an optional `model` that defaults to `MODEL`. With your two prompt templates stored in string variables:

```python
orchestrator = FlexibleOrchestrator(
    orchestrator_prompt=my_orchestrator_prompt,
    worker_prompt=my_worker_prompt,
)
results = orchestrator.process("Write a product description for a desk lamp")
```

`process(task, context=None)` contains the coordination logic. It calls the orchestrator first and the workers afterwards, and `context` is an optional dictionary.